**Grepped our whole repo for `user-profiles-` and found no header, yet the Claude API drops the enforcement fields. Where else could it come from?**

Look at the namespace you call. Some releases of the Anthropic SDK and CLI beta namespace add a user profiles beta to `anthropic-beta` on their own. `user-profiles-2026-09-04` and earlier ones leave out `enforcement_status` and `enforcement_actions`. Switch to the non-beta namespace:

| Language | Replace | With |
| --- | --- | --- |
| Python | `client.beta.user_profiles` | `client.user_profiles` |
| TypeScript | `client.beta.userProfiles` | `client.userProfiles` |
| C#, Go | `client.Beta.UserProfiles` | `client.UserProfiles` |
| CLI | `ant beta:user-profiles` | `ant user-profiles` |

Leave any other betas in the header as they are.